Direct API access is an opening in the runner egress rule that lets Claude Code self-hosted runners reach the Anthropic API without going through the self-hosted Agent Proxy (public beta). Keep a way to reopen it quickly, both for runners that register directly and in case you roll back the proxy. The opening isn't limited to the runner: while it is open, sessions can reach the Anthropic API directly too. Close it once every runner it covers registers through the proxy and passes the token check.